# Code review: sending to and reading from a Managed Agents session in Rust

A pull request uses the beta Managed Agents resources of the Anthropic Rust SDK. Each variable holds the params type named in its comment.

```rust
client.beta().sessions().create(a).await          // SessionCreateParams
client.beta().sessions().update(b).await          // SessionUpdateParams, meant to send an event
client.beta().sessions().events().list(c).await   // EventListParams, meant to stream events
client.beta().sessions().archive(d).await         // SessionArchiveParams, meant to delete
```

**Line 1 is correct.** `create` calls `POST /v1/sessions` and returns `BetaManagedAgentsSession`.

**Line 2 picks the wrong method.** `update` posts to `/v1/sessions/{session_id}` and returns the session type. Events are sent with `client.beta().sessions().events().send(EventSendParams)`, which calls `POST /v1/sessions/{session_id}/events` and returns `BetaManagedAgentsSendSessionEvents`.

**Line 3 returns a page.** `list` calls `GET /v1/sessions/{session_id}/events` and yields `Page<BetaManagedAgentsSessionEvent>`. The author wanted a stream, so the method should be `stream(EventStreamParams)`, which calls `GET /v1/sessions/{session_id}/events/stream` and yields `EventStream<BetaManagedAgentsStreamSessionEvents>`. The inner type changes with the method.

**Line 4 does not match its stated intent.** `archive` calls `POST /v1/sessions/{session_id}/archive` and returns `BetaManagedAgentsSession`. Sessions have a separate `delete(SessionDeleteParams)`, which calls `DELETE /v1/sessions/{session_id}` and returns `BetaManagedAgentsDeletedSession`.

The remaining two session methods cover lookups: `retrieve(SessionRetrieveParams)` calls `GET /v1/sessions/{session_id}` for one `BetaManagedAgentsSession`, and `list(SessionListParams)` calls `GET /v1/sessions` for a `Page<BetaManagedAgentsSession>`.